"Always show your permission screen" is a rule without exceptions in connector sign-up with Claude (beta). The screen is where a person allows an OAuth client to access their account with you, and it displays:

* The client's name
* The host of the client's `redirect_uri`
* The email address of the person's account with your product

It stays mandatory when the request has `idp_hint=claude`. Anyone can put that parameter on a URL, so it establishes nothing about the person or the client, which might not be Claude.